**`fast_supported` in self-hosted Claude Managed Agents**

`fast_supported` is a setting in a model's entry that turns on fast mode for that model where it is off by default. On a self-hosted Claude Managed Agents server, fast mode starts off with the `bedrock` inference provider and with a model gateway in any format other than `anthropic-messages`. Set `fast_supported` to `true` for a model if the provider serves that model in fast mode. With `vertex`, fast mode is not available.